**Outcome evaluation in Managed Agents: which results are final?**

Four of the five. An outcome is a target defined for the agent to work toward, and Claude Managed Agents (beta) sends `span.outcome_evaluation_end` each time an evaluation cycle for it completes. The result tells you whether more is coming:

| Result | Effect |
| --- | --- |
| `needs_revision` | Another evaluation cycle follows |
| `satisfied` | Terminal |
| `max_iterations_reached` | Terminal |
| `failed` | Terminal |
| `interrupted` | Terminal |

A handler should therefore keep listening after `needs_revision` and treat evaluation as over on any of the other four. Code that waits only for `satisfied` would miss three of the terminal results.